A quarterly review is coming, and Ingrid, director of engineering at a property-listings company, must show whether automatically testing the team's coding agent is paying off. So far she has only anecdotes.

Her team runs continuous evals for Claude Code, a CI suite of task prompts with checks that define an acceptable result. Claude Academy's AI-native SDLC playbook gives leading and lagging indicators for measuring it.

There are two leading indicators. One is the eval pass rate over time, which the suite reports on every run. The other is how long a production incident takes to become a permanent eval.

The lagging indicator compares regressions caught in CI with regressions found in production, derived from the incident tracker.

Ingrid charts the pass rates from logged runs, records the time from each incident to its eval, and sets CI catches beside production regressions.